An in-house patent attorney at a sensor manufacturer suspects a competitor's new device copies a patented design. She has already run a quick screening that flagged several points of concern, and her general counsel now wants each part of claim 1 matched against the device with exact citations.

Anthropic's claude-for-legal repository treats these as two steps. The `ip-legal:infringement-triage` skill, in patent mode, produces the first-pass flag list. The `/claim-chart` skill in the `litigation-legal` plugin is the full chart that comes next: it has Claude parse the asserted claims into elements, map them against the accused product, and pin-cite every cell. She supplies the patent number and at least one asserted claim, both of which patent mode requires:

```
/claim-chart --patent --infringement --claim 1
```

The chart is a draft for attorney review, and its priority output is the needs-evidence list.